**From tools and a Claude LLM to an answer in LlamaIndex**

Once a Python program has LlamaIndex tools and a Claude LLM object, three steps remain: combine them into an agent, send a question and read the reply. The Claude Cookbook's March 2024 notebook gets the reply text from the `response` attribute of the object that `chat()` returns. The agent itself comes from `ReActAgent.from_tools`, with `ReActAgent` found in `llama_index.core.agent`. Below, `multiply_tool` and `add_tool` are calculator functions already wrapped with `FunctionTool.from_defaults`.

```python
from llama_index.core.agent import ReActAgent
from llama_index.llms.anthropic import Anthropic

llm = Anthropic(model="claude-opus-5-5")
agent = ReActAgent.from_tools([multiply_tool, add_tool], llm=llm, verbose=True)
response = agent.chat("What is 20+(2*4)? Calculate step by step ")
print(response.response)
```